One call is enough to give a stored text document (a memory) both a new name and new wording in a Claude Managed Agents (beta) memory store. The request includes the two fields together:

```
POST /v1/memory_stores/{memory_store_id}/memories/{memory_id}

{"path": "...", "content": "..."}
```

Either field can also be sent without the other. Developers used to `PATCH` or `PUT` for edits should note the verb, since this operation, UpdateMemory, is a `POST` addressed to the memory's ID.